A team is porting its warehouse inventory assistant from Python to C#. The Python version attaches a stopwatch to one particular Claude request, and the stopwatch automatically lands inside the client-wide logging. The developer doing the port assumes C# appends the extra step in the same way.

That assumption fails for the Anthropic C# SDK. Middleware is code that runs before a request is sent and after its response arrives, and a C# client registers it as a list, `Handlers = [first, second]`. All the other Anthropic SDKs put per-request middleware after the client's middleware. C# has you set a whole new list of handlers for that request, and the handlers run in the order of that list.

To reproduce the Python behavior, the developer writes out the full list for the request, with the logging handler first and the timing handler second. Logging then wraps timing.